`anthropic.types` and `anthropic.types.beta` are two modules of the Anthropic Python SDK that supply types for Claude API messages. `TextBlock` and `ToolUseBlock` come from the first, while the beta types `BetaTextBlock`, `BetaToolUseBlock` and `BetaMessageParam` come from the second. The Claude Cookbook's traditional tool calling loop imports from both and passes the beta and non-beta variants together to `isinstance`.

```python
from anthropic.types import TextBlock, ToolUseBlock
from anthropic.types.beta import (
    BetaMessageParam as MessageParam,
)
from anthropic.types.beta import (
    BetaTextBlock,
    BetaToolUseBlock,
)
```